The lead-finder skill in Anthropic's Small Business plugin admits a dimension to an Ideal Customer Profile only if the top and bottom quartiles of customers, the best and worst 25% by value, genuinely differ on it. If both quartiles are evenly spread across industries, for example, the skill tells Claude to say that industry is not part of the profile. Its guide warns that including such dimensions makes the profile look thorough and makes the search worse.